The logs at a podcast hosting company repeat one line all night: fetched tickets, found nothing new. A developer had scheduled the company's Claude-based ticket router to query the support ticket system every few seconds so that no creator would wait.

This setup is pull-based integration, in which your own code pulls the latest tickets on a given schedule and routes them at pull time. It is the easier way to connect a Claude router, but when the pull frequency is too high it might make unnecessary calls to the support ticket system. The empty fetches in the log are those calls.

The developer can lengthen the interval, remembering that a frequency set too low might make routing overly slow. If the ticket system can send webhook events, push-based integration is the other route; it needs a public endpoint.